**Q: Both `type` and `key` take a `text` field in Claude's computer use toolset. Can I route them to the same function?**

Keep them separate, because `text` means something different in each member of `computer_toolset_20260801`.

For `type`, `text` is a literal string to enter at the current keyboard focus. For `key`, it names a key or a `+`-joined combination to press, such as `"Return"`, `"ctrl+s"` or `"alt+Tab"`. So `"ctrl+s"` sent to `key` presses the shortcut, while the same value sent to `type` is typed out as characters.

`key` also accepts an optional `repeat` from 1 to 100, defaulting to 1. Pressing Tab four times looks like this:

```json
{
  "type": "tool_use",
  "id": "toolu_01Sb4g7TkY9wLu3pX6zM8eQc",
  "name": "key",
  "toolset_name": "computer",
  "input": { "text": "Tab", "repeat": 4 }
}
```